WIF Admin is the name of a Claude Platform API in the area of organization management. Its job is the management of service accounts, of federation issuers and of federation rules. The page at `https://platform.claude.com/docs/en/manage-claude/wif-admin-api.md` documents how each of the three is managed, separately from the Admin API guide on members, invites and keys.